**I've built automations for years, and I'd assume Tasklet still has a predefined workflow underneath that keeps the model on rails. Does it?**

According to Anthropic's case study, the Tasklet team chose the opposite on purpose: it lets the model reason through the workflow rather than constraining it with predefined logic. Andrew Lee, Tasklet's CEO and a co-founder of Firebase, put the question as, "What if the workflow goes away and you just let the agent reason about what to do?" He acknowledged the earlier objection, that such an approach wasn't reliable enough because models weren't smart enough. His answer was, "But the models are smart enough now."